The finance lead of a nonprofit is reviewing a proposal to trial an AI assistant and refuses to approve it on anecdotes. She asks for measured results from a comparable organization, along with the sample size behind them.

Prosper Global, a global humanitarian organization, collected such numbers in the midline survey of its Claude pilot, reported in its customer story on claude.com. The survey covered 42 users across 13 teams. Of those users, 98% reported faster workflows. The average time reduction across tracked tasks was 88%, and more than 540 hours were saved across 29 tracked tasks in a single month. For her review, the scope of each figure matters. The 98% is what users reported about their own workflows, the 88% applies to tracked tasks, and the 540 hours cover one month and 29 tasks.